A genealogy app displays the first sentence of Claude's reasoning under each suggested family link. Once in a while the page crashes, even though the Claude API response finished normally and the answer looks fine.

The code assumes that every thinking block, the part of `content` that carries Claude's reasoning, contains text. A summary can be missing from a response that ends normally, so the `thinking` field may be an empty string. This Python version allows for it:

```python
for block in content:
    if block["type"] == "thinking" and block["thinking"]:
        show_caption(block["thinking"])

messages.append({"role": "assistant", "content": content})
```

Only the caption is skipped. The block stays in the history, because a thinking block with no summary is still valid when it has a `signature`, the encrypted full thinking. It goes back to the API unchanged, like any other thinking block.